**I took the `slack_channel_deleted` confirmation from Claude Tag to mean everything was wiped on the spot, Bundles included. Correct?**

Wrong on both counts. When the Claude Tag API (beta, Claude Enterprise organizations only) confirms a channel removal, two things are gone at once: the channel's settings and its Bundle attachments, meaning the links between the channel and its Bundles. The rest of the deleted data, such as sessions, transcripts, memory, and routines, is deleted in the background, so that work may be unfinished when the response arrives.

The Bundles themselves aren't deleted, and neither are their contents. Removal only drops the channel's attachments to them. The background timing gives you no chance to reverse the removal, which can't be undone.